Priya maintains internal tooling for a small design agency and wants to see a working sample of a typed shortcut for Claude Code before she writes her own. She has seen older plugins keep these as single Markdown files and wants a reference in that shape.

The GitHub repository anthropics/claude-plugins-official has one at `plugins/example-plugin/commands/example-command.md`. It is an example slash command, meaning a command a user types after a slash, and it demonstrates slash command structure and frontmatter options, the YAML settings at the top of the file. It uses the legacy `commands/*.md` layout. Its frontmatter reads:

```yaml
---
description: An example slash command that demonstrates command frontmatter options (legacy format)
argument-hint: <required-arg> [optional-arg]
allowed-tools: [Read, Glob, Grep, Bash]
---
```

Below that come sections for arguments, instructions, a frontmatter reference and example usage.